**The `@anthropic-ai/sdk/helpers/json-schema` import**

`@anthropic-ai/sdk/helpers/json-schema` is the TypeScript module that exports `jsonSchemaOutputFormat`, the helper for Claude structured outputs (responses that follow a JSON schema) with a plain schema. Its argument is the JSON schema object itself. An inline schema ending in `as const` gives `parsed_output` the matching object type or `null`. An imported or generated schema leaves it typed as `unknown`.

```typescript
import { jsonSchemaOutputFormat } from "@anthropic-ai/sdk/helpers/json-schema";

const format = jsonSchemaOutputFormat({
  type: "object",
  properties: { city: { type: "string" } },
  required: ["city"],
  additionalProperties: false
} as const);
// parsed_output: { city: string } | null
```